PR Steward, the Claude Code feature that watches GitHub pull requests, may skip a pull request when it has started on many others in the same Claude organization within a short time. The first step is to comment `@claude steward` on the pull request it skipped. Then look for the `claude-pr-steward-watching` label. If the label still isn't there, post the same comment again later.